# `blocked by an unexpected stop earlier in this session (reconnect via /mcp)`

Claude Code shows this text for an MCP (Model Context Protocol) server that stopped unexpectedly earlier in the current session and is now blocked. The message relates to stdio servers that exit or fail to start. Its parentheses give the recovery step, which is to reconnect the server through this command:

```text
/mcp
```